An engineer maintains a lesson-drafting tool used by dozens of tutoring businesses, with Claude served through Microsoft Foundry. If one business misuses the tool, she'd like the consequences to be able to land on that business alone and leave the others working.

User profiles address this. Each tutoring business is registered once and receives a `uprof_` ID, and requests carry it in the `anthropic-user-profile-id` header, so a safety enforcement action can apply to that customer instead of the whole organization.

Foundry adds a condition: attribution applies only to deployments hosted on Anthropic. Her first task is to check how each of her Foundry deployments is hosted. For those hosted on Anthropic, she creates the profiles in a Claude API organization, since Foundry lacks the `/v1/user_profiles` endpoints, and links the organization holding her Foundry resource to it before sending any ID.